A head of delivery at a software consultancy wants to know whether giving engineers an AI assistant changes only their speed, or also the way whole projects are run. Justin Spratt, Executive, AI Partnerships at the Australian AI and data analytics company Quantium, described the second kind of change in a Q&A with Anthropic. He said Quantium's development lifecycle "is now spec-driven rather than waterfall," and that the shift had come directly from how its engineers work with Claude day to day. The context was a company-wide deployment: Spratt said Claude Enterprise had been rolled out to all 1,200 Quantium employees, with 600 of them on Claude Code, including data scientists, engineers, consultants and back office staff.